Members of a Claude organization sometimes need help with matters that their own organization controls, such as getting access, obtaining a seat, or using a feature the organization manages. On Team and Enterprise plans, a Primary Owner or Owner can name an in-house person or team to receive these questions. Claude calls that designated person or team the internal help contact.